**How to choose and state an evaluation framework with the bio-research plugin**

The reference file `03-optimization-function.md` ("SKILL 3: Optimization Function Selection") belongs to the scientific-problem-selection skill of the bio-research plugin in Anthropic's anthropics/knowledge-work-plugins repository. It addresses a project's impact if successful, while Skill 2 addresses its likelihood of success. These steps follow its first three phases.

1. **Categorize the project (Phase 1, 5 minutes).** Claude asks three questions. The first is the primary goal: (A) understand how biology works, (B) enable new experiments or capabilities, (C) solve a practical problem, or (D) something else. The second asks what success would look like in 3-5 years, in 1-2 sentences. The third asks who cares if the project succeeds. Claude uses the answers to help identify the right optimization function, meaning the metrics used to judge the work.

2. **Learn the three frameworks (Phase 2).** Each one has two axes. Basic Science asks how much we learned and how general or fundamental the object of study is. Technology Development asks how widely a tool will be used and how critical it is for the application. Typical Invention/Application asks how much good is done and for how many people.

3. **Match the goal to a framework (Phase 3).** Goal A leads to Basic Science, goal B to Technology Development and goal C to Invention.

4. **State the framework aloud.** The template is "This project should be evaluated as [basic science/technology development/invention]."

5. **Define and score the axes.** Name the specific metric that each of the X and Y axes measures, then rate each one Low, Medium or High and give your reasoning.

6. **Check the threshold.** The project should reach at least medium-high on one axis. Low-medium scores on both axes signal a problem.